**Briefing: severance and release under the termination-review skill**

**Scope.** Step 4 of termination-review, a skill in the employment-legal plugin of Anthropic's claude-for-legal repository, deals with severance and the release, meaning the employee's waiver of claims.

**Starting questions.** The step works from the standard severance practice recorded in the plugin's configuration. It asks whether severance is being offered, whether the amount follows a formula or is discretionary, and whether a release is required. The skill's answer to the last question is usually yes when severance is paid, because the severance is the consideration for the release.

**Employees aged 40 or over.** According to the skill, federal law (OWBPA) imposes specific requirements here. They affect the consideration period, the revocation period and the required advisements. Group terminations add required decisional-unit disclosures.

**No day counts from memory.** The skill explains that the consideration period is not one number. It differs among an individual termination, a group reduction in force (RIF) and a group exit incentive, and the rule also depends on the employee's age and how many employees are affected. Claude is told, "Do not state the day count from memory". It is to research the currently operative rule for the specific situation, look for state-law analogs or parallel release requirements, cite primary sources and verify currency.

**Further limits on the release.** As a separate matter, Claude considers whether any of three kinds of restriction apply:

- State-specific waiver restrictions, since some states limit what can be released or require specific language.
- Federal or state restrictions on non-disclosure or non-disparagement clauses that relate to sexual harassment, discrimination or other protected categories.
- Separation-agreement rules on NLRA-protected activity.